# Troubleshooting: A Managed Agent Does Not See the Repository's Skills

**Symptom.** A session in Claude Managed Agents (beta, flag `managed-agents-2026-04-01`) mounts a GitHub repository through a `github_repository` resource, yet a skill that you expected is missing or the set of skills is wrong. A skill here means a directory with a `SKILL.md` instruction file.

**Check the environment type.** Repository skills are discovered only on Anthropic-hosted environments, because self-hosted sandboxes do not clone GitHub repositories. In the Python SDK, with `client = anthropic.Anthropic()`, a suitable environment is created like this:

```python
env = client.beta.environments.create(
    name="repo-skills-demo",
    config={"type": "anthropic_cloud", "networking": {"type": "unrestricted"}},
    betas=["managed-agents-2026-04-01"],
)
```

**Check the URL.** The resource clones the repository into the container at session start, and its `url` must have the form `https://github.com/{owner}/{repo}`. Remove any `.git` suffix and replace an SSH address with the plain HTTPS form.

**Check the directory layout.** The scanner looks in a single location, `.claude/skills/` at the repository root. A `.claude/skills/` folder elsewhere in the tree is outside that location. Every skill needs a directory of its own, and `SKILL.md` must sit at the top level of that directory, as in `.claude/skills/<skill-name>/SKILL.md`. Claude Code follows the same convention, so a repository already arranged for Claude Code matches.

**Check the ref.** Discovery follows whatever the resource checked out. If a new skill exists only on a feature branch while `checkout` is `{"type": "branch", "name": "main"}`, the agent gets the skills on `main`. Create the session with the branch that contains the skill.